The corporate-legal `matter-workspace` skill in Anthropic's claude-for-legal repository keeps all matter data under `~/.claude/plugins/config/claude-for-legal/corporate-legal/matters/`, with one folder per slug, the matter's short name:

```
matters/
└── <slug>/
    ├── matter.md
    ├── history.md
    ├── notes.md
    └── outputs/
```

`matter.md` records the client, counterparty, matter type, key facts and overrides. `history.md` is a dated log of events, decisions, drafts and reviews. `notes.md` holds free-form working notes, and `outputs/` is an optional subfolder for skill outputs on that matter.